On Claude Opus 5.6, base input costs $4 per million tokens, while storing a prompt prefix costs $5 per million for 5 minutes or $8 per million for 1 hour. Those figures are 1.25 times and 2 times the base input price. They are the cache write multipliers of Claude API prompt caching, for the 5-minute and 1-hour lifetimes (TTLs) respectively.